**Q: I remember the "Unable to read managed policy settings" exit in Claude Code only hitting people logged in with claude.ai or Console accounts. Is that still the rule?**

That described versions before v2.1.285. Back then, only sessions signed in with claude.ai or Claude Console credentials exited with `Unable to read managed policy settings.`, and a read that the operating system denied produced the exit too.

Both points changed in v2.1.285. The exit is no longer limited to those two kinds of credentials: it occurs when a managed settings source your organization deployed exists but can't be read, for a reason such as an I/O error, and no other admin source supplies a policy. A denied read, such as on a root-only file, now lets the session start without that source's policies.